**Q: I never want to pay beyond my subscription. Can I make Claude Code stop asking about API credits altogether?**

Yes. Log out and log back in using only your subscription. In your terminal, run:

```
claude logout
claude login
```

During the login, authenticate with your Pro, Max, or Ultra plan credentials alone, and avoid adding any Claude Console credentials. Claude Code then uses only your plan allocation and won't prompt you to use API credits when you reach your limits. Also check for an `ANTHROPIC_API_KEY` environment variable on your system. If one is set, Claude Code authenticates with that key instead of your subscription, and API usage charges result.